**`details_to_extract` at both stages of meta-summarization (Python)**

`details_to_extract` is the list of key aspects that a legal summary should cover. In Anthropic's Python example of meta-summarization, where Claude summarizes chunks and then merges those summaries, the list is used twice. The chunk stage passes it to `summarize_document()`, the single-pass helper, for every chunk. The merge stage joins its items with newlines and places the result in the final prompt under "Focus on these key aspects:".

```python
details_to_extract_str = "\n".join(details_to_extract)

chunk_summaries = [
    summarize_document(
        chunk, details_to_extract, model=model, max_tokens=max_tokens
    )
    for chunk in chunk_text(text)
]
```